Claude Mythos 5.2 requires verification before an organization can use it. Anthropic runs verification programs, and the Cyber Verification Program is one example. To request access to Claude Mythos 5.2, an organization picks the program that covers its use case and applies to that program. Until it has been verified through such a program, the organization is not eligible for the model.